Rent or management fees paid to a related party at above-market levels are brought to market rates when EBITDA is normalized, backed by supporting documentation and a recorded comparison with market rates. Any personal expenses run through the business are taken out too. These steps make up the related party adjustments, the last of six common EBITDA adjustments in datapack-builder, a skill from the investment-banking plugin in Anthropic's financial-services GitHub repository.